**How to contribute a skill or an agent to anthropics/financial-services**

The anthropics/financial-services repository holds Claude for Financial Services, Anthropic's reference agents, skills and data connectors for finance work. It is licensed under the Apache License 2.0. Its content is markdown and YAML, and changes arrive by forking the repository, editing files and opening a pull request.

*Adding a skill.* Skills are authored once in the vertical plugins, and each agent bundles a synced copy of the ones it needs.

1. Place the new skill under `plugins/vertical-plugins/<vertical>/skills/`.
2. Propagate it to any agent that bundles it:

```bash
python3 scripts/sync-agent-skills.py
```

*Adding an agent.* An agent is a self-contained plugin that owns a workflow end to end, and a new one needs two directories.

1. Create `plugins/agent-plugins/<slug>/` and give it `agents/<slug>.md` and a `skills/` directory.
2. Create a matching `managed-agent-cookbooks/<slug>/` directory, the location used for Managed Agent wrappers for headless deployment.

*Before pushing.* Contributors are told to run the check script:

```bash
python3 scripts/check.py
```

The script does three things. It lints every manifest, it verifies that all cross-file references resolve, and it fails if any bundled skill has drifted from its vertical source. The last test ties back to the sync step, since an agent's bundled copy of a skill has to agree with the version kept in the vertical plugin.